**Registering app tools on an MCP Apps SDK version below 1.7.0**

An MCP App whose view (its rendered UI in Claude) uses a `@modelcontextprotocol/ext-apps` release earlier than 1.7.0 can't register app tools with the schema library method. Developers in that position can move to 1.7.0 or later, or set the `onlisttools` and `oncalltool` handlers in place of that call. Attempting the call on the old package produces this error:

```
app.registerTool is not a function
```